New to a revenue operations team, an analyst has to share a document update in the company chat. His first draft reads like a formal memo, and his second is full of exclamation marks. The before/after examples in the brand-voice-enforcement skill of Tribe AI's Brand Voice plugin give two tone settings for an internal Slack message.

Formality is LOW, which the example describes as contractions, short sentences and phrases like "tag me." Energy is MEDIUM, defined as informative without being overly enthusiastic. The sample message, written for a fictional B2B SaaS company, opens with "Heads up" and ends with "Questions? Tag me." Between those lines it simply lists two changes to the brand guidelines. Applied to the analyst's drafts, the LOW formality setting loosens the memo and the MEDIUM energy setting calms the overexcited version.